Claude Mythos 5.2 has the Claude API ID `claude-mythos-5-2` and offers the same capabilities as Claude Fable 5.2. The two differ in who can use them. Claude Mythos 5.2 is available to organizations that Anthropic has verified through its verification programs, one example being the Cyber Verification Program. Claude Fable 5.2, by contrast, is open to all customers on the Claude API.